A release manager at a language-tutoring company has to tell his team what changed in the iPhone video library before they approve an update. He unzips the download, searches every folder for a list of changes, and comes up empty.

According to the iOS versioning reference in the video-sdk skill of the Zoom plugin for Claude, he is looking in the wrong place. The changelog for the Zoom Video SDK on iOS, meaning its record of release details, is not bundled in the SDK package. It is hosted externally, on the developer support portal.

The reference lists this among the points of drift to watch: "Changelog content is not bundled in package; release details are external." The package does carry an internal version file, which read `v2.5.0(33006)` in the recorded archive, so the manager can note his version there and then read the release details on the portal.